**Can I attribute Claude Code API requests to a plugin or skill? And why does `marketplace.name` say "third-party" on some of them?**

The `claude_code.api_request` OpenTelemetry event has six attribution attributes covering agents, skills, plugins and MCP: `agent.name`, `skill.name`, `plugin.name`, `marketplace.name`, `mcp_server.name` and `mcp_tool.name`.

The `"third-party"` value is a redaction. When a mod that comes from outside the official marketplace and the built-in bundle calls `$.model`, the event includes `marketplace.name`, but Claude Code replaces the real name with `"third-party"`. To see the unredacted marketplace name for those calls, set this environment variable before starting Claude Code:

```bash
export OTEL_LOG_TOOL_DETAILS=1
```